# Worked example: measuring escape to RFQ in two segments

The `supplier-escape-to-alternate-source` chain in Anthropic's Claude for Manufacturing plugin judges itself by one headline figure: the time from escape (parts first placed at or past a customer) to the issue of an alternate-source request for quotation (RFQ). Root cause analysis occupies the middle of that span and may last days or weeks, so no one skill can own the whole figure. The chain splits it in two using three stamps.

| Stamp | Author | Location | Moment |
|---|---|---|---|
| `escape_detected_at` | `ncr-writeup` | `ncr.md` | Containment first places parts at or past a customer |
| `determination_made_at` | `root-cause-capa` | `supplier-caused-flag.md` | The flag is raised |
| `rfq_issued_at` | `supplier-quote-request` | Its own sourcing record | The package goes out |

The first segment runs from `escape_detected_at` to `determination_made_at` and contains the investigation. The second runs from `determination_made_at` to `rfq_issued_at`, and the skill identifies it as the dead time that the chain actually eliminates.

The skill's own illustration uses an investigation lasting a week and a handoff cut from two weeks to two days.

| Segment | Before | After |
|---|---|---|
| Investigation | One week | One week |
| Handoff | Two weeks | Two days |

With segments kept apart, the table shows that the handoff improved while the investigation held steady. These figures are an illustration and not a measured result. Remove `determination_made_at` and both rows merge into a single number. A blended figure of that kind hides which half moved, and the handoff vanishes behind an investigation that can legitimately take weeks.